Amara manages forty field engineers and keeps a hand-maintained list of names so she can invite each one to her troubleshooting workspace in Claude.

Her company is on the Enterprise plan, so she can share the classic project with a group instead of adding members individually. This feature requires Enterprise and is currently in beta. Before it works, an admin needs to turn on "Share resources with this group" in the group's visibility settings. Amara then does the following:

1. Click "Share" to the right of the project name.
2. Type the group name in the Add people or groups field.
3. Select the group, which appears with a group icon and the label Group.
4. Select "Can view" or "Can edit."
5. Click "Share."

Project sharing also has to be enabled for her organization and role.